**Looking at old metrics, our headroom on Sonnet 4 grew in mid-July 2025, yet nobody here filed a request. Opus 4 did the same a week later. What happened?**

Anthropic raised the limits on its side. Rate limits for Claude Sonnet 4 on the Claude API were increased on July 17, 2025, and rate limits for Claude Opus 4 on the Claude API were increased on July 24, 2025. That matches the one-week gap you see.

For customers with usage tier 1–4 rate limits, each change applied immediately to the account with no action needed, which explains why you find no request in your records. Both increases were announced for the Claude API, and the automatic rollout was stated for accounts on tiers 1 through 4.